Jackie Bow, technical lead of Anthropic's Detection Platform Engineering team, traced a shift in her perception to one request. She asked Claude Code to add a button to the interface of CLUE, her team's detection and response platform, and expected a slog of JavaScript frameworks and CSS debugging. By Anthropic's account, Claude Code implemented the feature immediately and did it better than she would have. "That was when I realized I'm not bound by my own technical limitations anymore," she said.